After moving his client's description file to a new folder on the website, Owen finds that logins to his booking server fail. The login service can download the file but calls it invalid.

The file is an OAuth client metadata document, which an MCP client uses to identify itself to an authorization server. It has two rules to satisfy. Its `client_id` must be identical to the document's own URL, including any trailing slash, so Owen must update that value after the move. The redirect URI sent in the request must also appear in `redirect_uris`.

Ports deserve a look too. Authorization servers should accept any port for a loopback IP address such as `127.0.0.1`, but some compare the port as well. With the MCP Inspector's default, Owen can list the exact URI, `http://127.0.0.1:6276/oauth/callback`.